**Prototype on the Messages API now, move to Managed Agents later: do I lose tunnel support?** *I don't want to paint myself into a corner on day one.*

You keep it. On the Claude API, MCP tunnels on Claude Platform work from both the Messages API and Claude Managed Agents. Each has the same status, research preview, and each covers all models.

A tunnel links your workspace to private Model Context Protocol (MCP) servers. Once it is active, meaning it has an active CA certificate and your tunnel stack is connected, both APIs can reach those servers. The Messages API takes the server's URL through the MCP connector, while Managed Agents lets you attach the tunnel to an agent in the Claude Console. A tunnel created in the Console is not available as a connector in claude.ai.